"Estimated square footage from a photo is the single most common way a job goes underwater." That claim supports a rule for Claude: a photo yields no quantity unless an object of known size appears in the frame. A companion instruction has Claude report, photo by photo, what the image contributed and what remained open, for example a legible nameplate and visible rust alongside an undetermined age and roof access still to confirm. The claim and both instructions belong to the proposal-builder skill in Anthropic's Small Business plugin.